Prompt caching receives two lessons in Claude with Amazon Bedrock, a Claude Academy course: one on prompt caching itself and a second on its rules. Ahead of those come single lessons on extended thinking, image support, PDF support and citations. Anyone searching the course outline for these six topics will find them under the heading "Features of Claude".